`data/tls.crt` is the server certificate you replace when renewing a Claude Platform MCP tunnel (research preview) deployed on Docker Compose without programmatic access. Sign the replacement with your existing CA; the CA registered in the Claude Console stays the same. From a fresh shell, set `TUNNEL_DOMAIN` first.

```bash
export TUNNEL_DOMAIN=YOUR_TUNNEL_DOMAIN_HERE
openssl req -new -key data/tls.key -out /tmp/server.csr \
  -subj "/CN=${TUNNEL_DOMAIN}"
openssl x509 -req -in /tmp/server.csr \
  -CA data/ca.crt -CAkey data/ca.key -CAcreateserial \
  -out data/tls.crt -days 90 \
  -extfile data/tls.ext
```